Before anything else in troubleshooting a Zoom App, three things should be established, according to the Zoom plugin for Claude. One is where the app is running, with `inMeeting`, `inMainClient`, `inWebinar` and `inImmersive` given as example contexts. Another is whether the Zoom Apps SDK arrives as an NPM import or as the CDN's `window.zoomSdk`. The last is how Marketplace is set up: allowlisted domains, scopes and required capabilities. The plugin's checklist "Forum-Derived Top Questions (Zoom Apps)" groups these under the heading "Fast Routing Questions (Ask First)".